**New to this. How recent is Claude Fable 5.1's knowledge? I see two different "cutoff" terms and can't tell which matters.**

For Claude Fable 5.1 both point to the same month: the reliable knowledge cutoff is June 2026, and the training data cutoff is June 2026 too. The reliable knowledge cutoff marks the date up to which a model's knowledge is at its most extensive and dependable, so it's the one to consult when judging what the model is likely to know well. Don't confuse either cutoff with the release date. Claude Fable 5.1 was released on September 1, 2026, a few months after both cutoffs.